Mei's command-line script asks Claude to total a freelancer's invoices using a couple of tools. She has no use for the intermediate messages, yet she wrote an empty loop just to push the conversation to its end.

The empty loop can go. In the Anthropic TypeScript SDK, the `BetaToolRunner` returned by the beta `toolRunner()` call has a `runUntilDone()` method, which waits for the conversation and returns the final assistant message. It differs from `done()` in that it eagerly reads the stream, so Mei doesn't iterate anything herself. The runner is also directly awaitable, and awaiting it is equivalent to calling `.runUntilDone()`. Either form below gives her the final message.

```ts
const finalMessage = await runner.runUntilDone();
```

```ts
const finalMessage = await runner;
```